**Only one delta per browser call: bug?**

*Logging stream events from the Messages API. Every `navigate` or `left_click` call from the browser toolset shows exactly one `input_json_delta`. Is my proxy buffering?*

Your proxy isn't needed to explain it, since this is the defined behavior. Claude's browser use tool (`browser_toolset_20260801`) supports whole-input streaming only. For each member call, meaning a call to one tool in the toolset such as `navigate`, the `input` is delivered as one complete `input_json_delta` instead of a series of fragments.

Build your client to expect the full arguments at once. Sending the `fine-grained-tool-streaming-2025-05-14` beta header won't break the input into pieces: the API doesn't accept that header on a request with the browser toolset and returns an `invalid_request_error`.